# Fast startup and permission to run a local `.ps1` hook

A PowerShell hook script on Windows should start quickly and must be allowed to execute as a local file. Claude Code command hooks cover both needs with arguments passed to the interpreter:

```json
{
  "type": "command",
  "if": "PowerShell(Remove-Item *)",
  "command": "powershell.exe",
  "args": ["-NoProfile", "-ExecutionPolicy", "Bypass", "-File", "${CLAUDE_PROJECT_DIR}/.claude/hooks/block-rm.ps1"]
}
```

Quick startup comes from leaving the user's PowerShell profile unloaded, which is the job of `-NoProfile`. Running the local script, provided Group Policy doesn't block it, is the job of `-ExecutionPolicy Bypass`.